A student weighing finance careers asks how a central finance group differs from the teams that sit next to sales. Alice Fong's account of Anthropic gives one answer. Fong joined Anthropic's corporate finance and strategy team in March 2025, and in her May 2026 article she places corporate finance at the center of the finance organization. The other finance teams work directly with the business; go-to-market finance, for instance, partners with sales. What they learn flows back to corporate finance. Her team then prepares the narrative that the CFO and the board need: how revenue performed, what is happening to margins, how cash is being deployed, and what all of it means for the rest of the year.